An onboarding specialist drafts plans with Claude, then copies the text into an email so the hiring manager can mark it up. Versions multiply, and she loses track of which one is current.

Claude Docs lets her share and edit the document with her team directly in Claude. When she asks Claude for the plan as a doc, it opens beside the chat and she can edit it there. At that point other people can't open it, and that remains true until she shares it. She clicks Share, adds the hiring manager, and gives that person edit access. The manager can then change the plan in the doc or leave a comment on it.